Running notebooks as a test, linting and formatting Python, and reviewing code are the three jobs that automated tools perform in anthropics/claude-cookbooks. Execution is handled by nbconvert. Linting and formatting fall to ruff, which supports Jupyter natively. The review is done by Claude, under the name Claude AI Review. The Claude Cookbooks contributing guide groups these tools under the heading "The Notebook Validation Stack."